Intercom Analysis is one of the three core skills in the Intercom plugin for Claude Code. It activates automatically when the user asks questions about their support data. Once active, the skill retrieves conversations from the connected Intercom workspace, identifies recurring themes in them and produces pattern reports. Those reports include prioritized recommendations.